**What to supply so that Claude delegates**

Good tool definitions, not delegation commands, are what a developer provides to get Claude handing work to specialized helper agents. Once those helpers exist as tools and their definitions describe them clearly, Claude's latest models (current models include Claude 4.6 and later) spot the tasks that gain from being delegated and pass them along unprompted. Excess is possible: Claude Opus 4.6 may delegate where a direct approach would do. Anthropic refers to this built-in capability as subagent orchestration.